**Are there evals where a train/test split actually hurts? Ours compares pairs of cases against each other.**

Yes, and yours is one of them. When hill-climbing a Claude-powered app on an eval, skip the split if the set is small or the metric is cross-case: pairwise ordering, ranking, or anything that fragments inside a slice. Score the whole set every round instead. Use reps, meaning repeated runs of each prompt, to tighten the noise. The analyzer, which reads transcripts to propose changes, should read a few targeted failure transcripts rather than a fixed slice. The price is that nothing is held out, so the per-round scores are labelled directional in the report and the headline is a number to iterate on, not one to publish.